Grant seasons change as proposals go out, so a chart of funding options drawn at the start is more useful if the researcher can return to it. On Claude.ai, the researcher can reopen Claude's chart partway through the season, report a submission and ask Claude to redraw it to match what remains. The option that keeps the chart available for these return visits is Save as Artifact.